Users of a recipe app complain that last week's meal plans listed odd quantities. The app calls the Claude API with an API key, and its developer never stored the requests or replies. He hopes Anthropic's audit trail for the organization holds them.

That audit trail is the Activity Feed of the Compliance API, and it will not have the text. The feed records resource events, meaning who did what and when, such as authentication, file uploads, and administrative actions. Prompt text and response text are absent from it.

Other Compliance API endpoints do not fill the gap for this app. Claude Console workloads, and Claude API workloads authenticated with an API key, expose no message content, apart from flagged messages that the Safety Cases API returns. The chat, message, and file endpoints serve Claude Enterprise content only. To debug future meal plans, the app has to log its own prompts and responses.